**Triage Guide: Ruling Out Other Causes Before Blaming the Model**

A poor baseline on an eval of a Claude-powered agent invites the conclusion that the model cannot do the task. The `/claude-api hillclimb` workflow, which tunes an app against a fixed eval in rounds, has checks that rule out other explanations before round 1.

**Perhaps the intended model never answered.** The model named in your config does not prove what served the requests. Send one smoke case, a single trial run, and read the `model` field of the response. If the server silently substituted another model, every comparison is invalid.

**Perhaps the mechanism was never connected.** Scores often rest on a memory store the agent writes to, a tool it should call or a file it should read. When results look as though that mechanism has no effect, examine the wiring first. A one-off probe showing that the mechanism works end-to-end is required before any score is trusted, high or low.

**Perhaps the answers were fine and the grading was wrong.** Pull a handful of the lowest-scoring baseline cases. Set the model's actual output beside the judge's reasoning and the expected value. An unfair judge shows up as reasoning that penalizes a sound answer, and bad ground truth shows up as an expected value that is itself mistaken.

The third cause is costly to miss. A wrong rubric or wrong expected value stays in place through the whole climb, and each round then tries to fix the harness for what is really a measurement error.